Tool helpers are a feature of Anthropic's Python and TypeScript SDKs for the Claude API, launched in beta on September 17, 2025. They simplify creating and executing tools. Two pieces do that work: type-safe input validation, and a tool runner that automates tool handling in conversations.